**When the API stops accepting a beta value**

A Terraform configuration may send an `anthropic-beta` header value that the API no longer accepts. For a Bundle attached to a Slack channel or workspace through the Anthropic Terraform provider, the documented fix has two steps: edit the list so that it is correct, then apply with refresh turned off.

```shell
terraform apply -refresh=false
```

Provided nothing but that list has changed, the attachment is updated in place rather than replaced. The list in question is the `betas` argument of the `anthropic_beta_claude_tag_bundle_target` resource.